**Q: I built a skill that verifies Claude's changes and it works nicely for me. How do I get my teammates' Claude Code sessions doing the same thing, short of nagging them?**

Check the skill into your project's `.claude/skills` directory:

```
.claude/skills
```

Once the skill's folder, with its `SKILL.md`, is checked in there, the whole team inherits it. Because the skill's description triggers it when a finished change matches, nobody needs to remember to ask for verification. Everyone's work goes through the same steps automatically: the test suite runs, the diff is read, weakened tests are checked for, and a pass or fail is reported with evidence.